**Q: What setup does the launch-your-agent skill start from before I customize anything, and what makes it into the first version?**

Anthropic's launch-your-agent skill for Claude Code starts from one agent on Claude Managed Agents. The model is Opus-class by default, or Sonnet when speed or cost matters more for the use case. The agent gets the full toolset and a cloud environment, and its output is drafts-only. Work begins with an Outcome kickoff, which uses `user.define_outcome` with max_iterations set to 3.

That starting point is not a ceiling for v0, the first version. Any primitive, such as a connector, memory, a custom tool or skill, or a schedule, goes into v0 if the core job needs it and it can be wired now. Everything else is laid out as numbered v1/v2 increments in NEXT-DIRECTIONS.